Arnab Bose, Chief Product Officer at Asana, made a case for shared tasks over private AI chats in Anthropic's September 29, 2026 article on Asana's human-agent teams. He allowed that a highly AI-fluent person could probably get great quality responses from a one-on-one AI agent. His objection was that other reviewers then "don't know what the prompt was and what the back-and-forth was," so they cannot get aligned if they disagree with the guidance given. A shared task keeps the request, the pushback and the output in one place, and reviewers can revise the instructions behind the output.